`strictKnownMarketplaces` is the allowlist of marketplace sources in Claude Code managed settings, which organizations deploy to their developers' machines. On Claude Code v2.1.277 or later, a present but invalid value is enforced as an empty allowlist, so no marketplace source is admitted until it is fixed. An individual entry that is invalid or can't be enforced, such as a `hostPattern` regex that doesn't compile, is stripped, and the valid subset is enforced. Earlier versions drop the whole key when its value or any entry is invalid.